The "Inspect all connections" option gives a TLS-intercepting forward proxy access to both tokens of a Claude Enterprise MCP tunnel, the setup token and the connect token. Don't use it unless you trust the proxy with the pair. It brings two consequences: the forward proxy needs WebSocket settings, and after the tunnel client's image trusts the proxy's certificate authority (CA), the proxy can send requests of its own to your MCP servers. Require OAuth on each server for that reason.